**How do I get the events for one thread in a Claude API session? I have the session ID and the thread ID.**

Send a GET request to the List Session Thread Events endpoint, which is part of the Claude API's beta sessions reference:

```
GET /v1/sessions/{session_id}/threads/{thread_id}/events
```

The path takes two identifiers. Put the ID of the session in `{session_id}` and the ID of the thread within that session in `{thread_id}`. The endpoint lists the events belonging to that one session thread. Check that the final path segment is `events`, because the same prefix ending in `stream` is a separate endpoint, Stream Session Thread Events, which streams a thread's events instead of listing them.